Automating customer onboarding for Enterprise Frontier Safeguards (EFS) on Claude Platform means a workload makes the calls, so it authenticates with a Workload Identity Federation token scoped `workspace:developer`. A person doing the same work on their own machine uses CLI sign-in. Either credential may act on any workspace, provided the workspace is in the organization that carries the customers' traffic. The calls covered by this rule, for user profiles and the eligibility list, are known as onboarding calls.